**Decision Guide: When the Email-Agent Demo Uses inbox-searcher**

In the email-agent demo of Anthropic's anthropics/claude-agent-sdk-demos repository, the file `email-agent/agent/CLAUDE.MD` tells the agent when to hand work to a subagent. Only one subagent is listed there: inbox-searcher, whose stated purpose is "Email search specialist for finding relevant emails through iterative searching".

**A yes to any of these questions points to inbox-searcher:**

- Is the user asking to find specific emails, or types of emails?
- Does the task call for a complex, multi-criteria email search?
- Do the emails need to be discovered through progressive refinement?
- Is the user looking for emails related to a topic, sender, date range or content?
- Is a comprehensive search across the entire email history needed?

**Requests that CLAUDE.MD gives as a fit for inbox-searcher:**

- "Find all invoices from Q4"
- "Show me emails from my boss last month"
- "Search for emails about the project deadline"
- "Find all unread emails with attachments"

These samples line up with the criteria. The request about the boss names a sender and a date range, the project deadline request names a topic, and the unread-with-attachments request combines two conditions.

**How results are to be presented:**

The same file has output formatting guidelines for email results. The agent should write them in markdown so they are readable, set important information such as subjects and senders in bold, keep the output to a reasonable amount of 20-50 emails, and include relevant metadata such as the date, the sender and attachments.